**Q: I assume the Lumin plugin for Claude has one tool to send a signature request and nothing for cancelling it. Correct?**

That's mistaken on both counts. The Lumin plugin for Claude has six signature-request tools, two of them for sending and one for cancelling:

- `send_signature_request_on_lumin`
- `lumin_send_signature_request_from_template`
- `get_signature_request_on_lumin_by_id`
- `remind_signature_request_signers`
- `cancel_signature_request_on_lumin_by_id`
- `lumin_get_signature_request_file`

The first two are the sending tools, and the second of those sends from a template. Cancelling is covered by `cancel_signature_request_on_lumin_by_id`. The plugin's Claude marketplace listing says Claude can send signature requests with a signing order and due date, check who has and hasn't signed, send reminders, and download signed copies with their Certificate of Completion.